The treasurer of an investment club has calculated a discount rate of 6% for a young, fast-expanding and risky company. It feels low to her, but she has nothing to compare it with.

A reference point comes from the `dcf-model` skill, which Anthropic includes in the model-builder plugin of its financial-services GitHub repository for building discounted cash flow (DCF) models. The skill discounts cash flows at the weighted average cost of capital (WACC), a blend of the cost of equity and the after-tax cost of debt, and it gives typical WACC ranges for three kinds of company. Large-cap, stable companies fall at 7-9%. Growth companies fall at 9-12%. High-growth or high-risk companies fall at 12-15%. Her 6% is below even the range for large, stable companies, and well short of the 12-15% typical for the kind of company that she is valuing.